**When the member's own account prevents a migration**

A migration of a personal Claude account into an organization can fail because of the account being moved. One case is volume: more data than a migration can move, which the Claude Compliance API reports as `source_too_large`. The other case is eligibility, since only a single-member personal account can be migrated. An account that does not qualify is reported as `source_not_personal_org`, `source_equals_target`, `user_not_sole_member_of_source` or `user_not_member_of_source`. These values appear in the `failure_reasons` array of an `account_migration_failed` activity from `GET /v1/compliance/activities`.